**Q: I gave Claude Sonnet 5.5 an Opus advisor for coding work and it never seems to call it. Will the suggested system prompt fix that?**

At the default effort, it didn't in Anthropic's check. The advisor tool lets the model doing the work consult a second model. On September 24, 2026, Anthropic ran Claude Sonnet 5.5 with a Claude Opus 5.5 advisor through that tool, making one attempt on each of 20 problems from the SWE-bench Pro coding benchmark.

At its default effort, `high`, Claude Sonnet 5.5 consulted the advisor on none of the 20 problems. The result was the same with and without the system prompt that the advisor tool documentation suggests for coding tasks. Consultations appeared only at `xhigh` effort, on 3 problems without the prompt and 4 with it.